**Is 16,000 always the right `max_tokens` for compaction?**

*Read that number somewhere and hardcoded it. We stream, at `max` effort.*

For your setup it is lower than recommended. For on-demand compaction on the Claude API (beta `compact-2026-09-04`), 16,000 or more is the general recommendation for `max_tokens`. Streamed requests at the top effort levels call for more: 64,000 at `xhigh` effort, and the model's output limit at `max` effort. Your streamed `max` requests should therefore use the output limit of the conversation's model. A value that is too low costs the whole summary: it gets cut off, and the response is a 200 with `stop_reason` `max_tokens`, empty `content` and no `compaction` block.